**Claude Code told me it ran into a limit while it was still thinking. I assumed I should turn effort up so it can finish. Right?**

It's the other way around. When Claude Code shows this message, the fix is to lower the effort level:

```
The last attempt reached the limit while still thinking
```

As the wording says, the attempt hit its limit before the thinking was finished, so choose a lower effort level than the one you were using. The advice holds in the CLI, the Desktop app and cloud sessions, since all three wrap the same Claude Code CLI. Don't confuse this message with `max_tokens must be greater than thinking.budget_tokens`, which is a separate request error.